**If I let the SDK's thread helper manage my Claude API message threads, do I need my own code for recovering after a refusal?**

Not for the thread switch. The rule for message threads is that after a response with `stop_reason: "refusal"`, you start another thread instead of continuing the one that was refused, and the SDK's thread helper does that for you. If you manage threads without the helper, your code has to start the new thread itself.

There's one exception to know about: a declined summary, meaning a refusal of the compaction call that writes a summary of the conversation. The start-another-thread rule has an exception for that case, so handle it separately from other refusals.